# How to load-test a tool in the MCP Inspector web client

These steps run repeated, concurrent calls against a tool on a connected MCP server from the Inspector's browser interface.

1. **Select the tool.** Open the Tools screen and pick the tool to test.
2. **Fill in its form first.** Every call in the run sends whatever arguments the form currently holds. To vary a value, use a placeholder: a message of `load {{seq}}` is filled in per call, so each call carries a distinct value.
3. **Choose Load test.** The button is next to **Execute Tool**.
4. **Pick the target.** The panel loads the selected tool, or a scenario that you paste in (a weighted mix of tools, resources and prompts).
5. **Set the load.** Enter the concurrency, the rate, the duration or request count, and a warm-up. An empty rate means as fast as possible. For stepped load, enter comma-separated **Steps**, by concurrency or by rate.
6. **Close the monitoring sidebar if you want server figures.** The run takes place in the browser, not on the backend, because the tab holds the connection with its transport, OAuth tokens, headers and negotiated era. Latencies include the browser-to-backend hop and the work of recording each call in the sidebar. With the sidebar closed, the figures measure the server rather than the page.
7. **Choose Start.** A progress line reports the calls so far and the latest p50 and p99 latency percentiles. **Stop** ends the run early.
8. **Read the summary.** Tables show counts and rates, then latency percentiles for successful and for failed calls. Warm-up, steps, stages and error messages appear when the run has them. The fields match those that the command line reports.